**Q: On my Mac, the Claude Code sandbox uses `network.httpProxyPort` with a MITM proxy and our custom CA. `gh` and `terraform` can't verify certificates. What's missing?**

Those tools need the macOS system TLS trust service, `com.apple.trustd.agent`, and sandboxed commands can't reach it by default. Go-based tools such as `gh`, `gcloud`, and `terraform` rely on it to verify TLS certificates in a setup like yours. The Boolean `sandbox.enableWeakerNetworkIsolation`, which defaults to `false`, grants that access:

```json
{
  "sandbox": {
    "enabled": true,
    "enableWeakerNetworkIsolation": true
  }
}
```

The cost is weaker security, because the trust service becomes a potential route for data exfiltration. Without a MITM proxy, list the failing tools in `excludedCommands` instead.